Sunita is wrapping her company's warehouse system so that Claude Code can operate it. She counts about 150 operations to expose and plans to split them across several small programs, assuming there's a maximum per program.

She is building a Model Context Protocol (MCP) server, and each operation is a tool. Claude Code doesn't impose a fixed cap on tools per server, so no such maximum forces the split. The practical limit is the context window budget.

MCP tool search, which is on by default, helps with that budget. It defers tool definitions until Claude needs them and loads only tool names and server instructions at session start. Where tools aren't deferred, they load upfront. That happens, for example, on Microsoft Foundry deployments hosted on Azure, which don't support tool search, so Sunita should keep those users in mind.